**Sequence of the Qualified Health and University of Texas System rollout**

Qualified Health built a platform with Claude Sonnet 4.5 that finds patients who qualify for evidence-based interventions and surfaces them to clinicians. Anthropic's customer story on its work with the University of Texas (UT) System describes these stages.

1. **Choosing a starting specialty.** Cardiology was picked on purpose. It offers well-established diagnostic criteria, clear clinical guidelines, and proven interventions with life-saving potential.

2. **Validating before wider use.** Every Qualified Health deployment passes through a staged process prior to broader use with partners. The stages include retrospective back-testing on historical data, automated evaluations, structured review by physicians, and controlled rollouts.

3. **The first month in use.** At the University of Texas Medical Branch (UTMB), the first month of deployment showed that up to a third of heart failure patients had room for improved optimization in guideline-directed medical therapy, which is treatment whose medications and dosages follow clinical guidelines.

4. **System-wide expansion.** Building on UTMB's results, the initiative began expanding across the UT System.

5. **Planned by the end of 2026.** New deployments were planned to help health systems across Texas identify patients eligible for evidence-based treatments in five further areas: primary care, vascular, gastrointestinal, rheumatology, and neurology specialties. This final stage was stated as a plan, with the end of 2026 as its target.